A freelance illustrator maintains her portfolio site with Claude Code on a Pro plan. She often leaves a long session open over lunch, and she wonders which models her work goes to and what the first message after a break will send.

Two changes in Claude Code 2.1.92, released April 4, 2026, answer her. The `/cost` command gained a breakdown per model and by cache hits for subscription users, so typing `/cost` gives her both views.

The same version gave Pro users a hint in the footer. It appears when she comes back to a session after the prompt cache has expired, and it shows roughly how many tokens the next turn will send uncached. The number is approximate, and the hint was announced for Pro users specifically.